**Q: Someone in our finance review claimed that caching Claude tool definitions doubles the input cost up front. Is that the real number?**

No. A cache write, the step that stores your tool definitions in Claude's prompt cache, carries a 25 percent markup over base input pricing. That markup pays back on the second request that hits the cache.

For a high-volume agent on the Claude API, enabling prompt caching on tool definitions from the start is the suggested first step, ahead of tool search, context editing and programmatic tool calling. The savings depend on the definitions staying stable so that later requests reuse the cached prefix. When modeling those savings, use the cache read price for your specific model, since it differs by model.